After a conversation on the Claude API adopts a `compaction` block (the signed summary from on-demand compaction), its ordinary turns keep carrying that block at the front of the history. Each of those turns needs a beta header, the same one that the original summarizing request needed. That header value is `compact-2026-09-04`: send it when requesting the summary and whenever the block travels in a request.